Some habits apply from the first step of building a Claude Code plugin to the last. Progress goes into TodoWrite, skills are loaded through the Skill tool, and the user is asked to confirm at key decision points. Specialized work goes to three agents named agent-creator, plugin-validator and skill-reviewer, while plugin-dev's own patterns serve as reference examples. Claude receives these standing instructions from the `/plugin-dev:create-plugin` workflow in Anthropic's plugin-dev plugin.